Fast mode for Opus 4.8 was deprecated as of October 30, 2026, according to the Claude Code 2.1.316 release notes dated October 31, 2026. The notes set its removal for November 30, 2026. They warned that after removal, fast mode requests on Opus 4.8 return an error and do not fall back to standard Opus 4.8. Migrating to Opus 5.5 was the stated way to keep the speedup.